The MCP Gateway, the Anthropic-provided component in MCP Tunnels (private beta), picks the MCP server for each request from Claude by looking at the subdomain. It therefore needs pairings of a subdomain prefix with the URL of an upstream MCP server, and each pairing is called a route. On Kubernetes with Helm, an administrator edits `values.yaml` and enters a minimum of one route under `gateway.config.routes`.